**Describing an OAuth token for an MCP server in a Managed Agents vault**

Four values can be set on a new MCP OAuth credential in a Claude Managed Agents vault (the store for MCP server credentials): the server's URL, the access token, the expiry time and the refresh settings. The Anthropic Java SDK collects them in one beta class, `BetaManagedAgentsMcpOAuthCreateParams`, which becomes the `auth` value of `CredentialCreateParams`.

```java
var oauth = BetaManagedAgentsMcpOAuthCreateParams.builder()
    .mcpServerUrl("https://mcp.slack.com/mcp")
    .accessToken("xoxp-...")
    .expiresAt(expiry)   // OffsetDateTime
    .refresh(refresh)    // BetaManagedAgentsMcpOAuthRefreshParams
    .build();

var params = CredentialCreateParams.builder()
    .displayName("Alice's Slack")
    .auth(oauth)
    .build();
```